**Would deleting this channel switch Claude back on?**

It would if the Slack workspace has `enabled` set to `true`, and in that case a channel where Claude has to remain off should be kept rather than removed from Claude Tag. Channels shared across an Enterprise Grid should also be kept, with Claude limited in them, because the workspace check isn't enough for them. The value comes from List Slack Workspaces in the Claude Tag API (beta, Claude Enterprise only), called with `include_inherited` as `true`. Java and PHP spell it `includeInherited`; C# and Go use `IncludeInherited`.